**Streaming Session Events in Claude Managed Agents (Go SDK, beta)**

A session in Claude Managed Agents is one run of a persistent agent, and it reports its progress as events delivered over server-sent events (SSE). In the Go SDK these calls live in the `client.Beta` namespace. The stream for a session comes from `client.Beta.Sessions.Events.StreamEvents`, which takes a context, the session ID and a params struct. Deferring `Close` right away releases the stream when the function returns.

```go
stream := client.Beta.Sessions.Events.StreamEvents(ctx, session.ID, anthropic.BetaSessionEventStreamParams{})
defer stream.Close()

// send the user message here, now that the stream is open

for stream.Next() {
    current := stream.Current()
    switch event := current.AsAny().(type) {
    case anthropic.BetaManagedAgentsAgentToolUseEvent:
        fmt.Printf("\n[Using tool: %s]\n", event.Name)
    }
}
if err := stream.Err(); err != nil {
    panic(err)
}
```

Ordering matters at the start. A stream delivers only the events that happen after it has opened, so `StreamEvents` is called before the user message goes out through `client.Beta.Sessions.Events.Send`.

Reading follows an iterator pattern. `stream.Next()` advances to the next event and `stream.Current()` returns it. Once the loop is over, `stream.Err()` reports whether the stream failed.

Every value from `Current()` has the type `anthropic.BetaManagedAgentsStreamSessionEventsUnion`, a union that stands for any kind of session event. Its `AsAny()` method yields the concrete event for a type switch. Concrete types include `BetaManagedAgentsAgentMessageEvent`, `BetaManagedAgentsAgentToolUseEvent`, `BetaManagedAgentsSessionStatusIdleEvent`, `BetaManagedAgentsSessionErrorEvent` and `BetaManagedAgentsSessionStatusTerminatedEvent`. The sketch above handles only tool use; a complete loop also prints messages, answers paused tool calls and decides when to exit.